**What each grader needs to be handed**

Code that checks a Claude-powered classifier's output needs the exact target value. A judge choosing between two candidate answers needs the baseline's response as the opponent. A judge scoring one answer on its own may need criteria specific to that case. These are the programmatic, pairwise and pointwise rubric methods, and each wants different material per case. In the build-eval workflow, all three kinds of material can live in the case's `expected` field.